**The `ext-auth` repository and auth extension status**

The `ext-auth` repository (github.com/modelcontextprotocol/ext-auth), together with each extension's own specification, is where to find the latest implementation status of the Model Context Protocol (MCP) auth extensions. There are two of them: OAuth Client Credentials, which provides machine-to-machine auth without interactive user login, and Enterprise-Managed Authorization, which provides centralized access control through an enterprise identity provider (IdP). Support for both is tracked separately from the core MCP authorization features.